Download first, erase second, archive third: that covers the preparation when a Claude Platform workspace stands between you and deleting an end customer's attached user profile. What matters is that both the downloading and the erasing happen before the archive. Files and message batch results left behind aren't removed, and you lose the ability to fetch or delete them. The step that closes off those options, irreversibly, is archiving the workspace.